**Three complaints, three patterns**

A nonprofit's grant-writing agent on the Claude API has three open bug reports. Funder lookups from hours ago still fill the transcript. Long applications come close to the context window limit. Each new conversation starts with no knowledge of the nonprofit's past awards.

Each symptom points to its own context-management pattern:

- **Stale lookups and finished reasoning:** context editing, which clears old tool results and thinking blocks at configurable thresholds.
- **A conversation likely to reach or exceed the limit:** compaction, which summarizes earlier context server-side into a compaction block. The application's handling of `response.content` is critical here.
- **Facts needed in later conversations:** memory, where Claude reads and writes files in a memory directory.

The first two act within a session, and only memory spans sessions. The developer can adopt all three, as many long-running agents do.